Which model writes the value in a Teable AI field when a project is being managed from Claude? It is a model operated by Teable rather than Claude. The same holds for Teable routines, for App Builder, and for any AI step that is part of a Teable app or automation. This statement comes from the Claude marketplace listing for the Teable plugin, which Teable makes for working with its projects from Claude.